**Q: If I call my GitHub MCP server "github" in the agent's server list, can the tools entry use a friendlier label like "GitHub Tools"? First time building a Claude Managed Agent in Go.**

Use the same string in both places. The tools entry refers to the server by repeating the name it was declared under. With the Go SDK's beta Managed Agents types, the GitHub MCP server is declared like this, inside `MCPServers` on `anthropic.BetaAgentNewParams`:

```go
anthropic.BetaManagedAgentsURLMCPServerParams{
    Name: "github",
    URL:  "https://api.githubcopilot.com/mcp/",
}
```

Its tools are then added in `Tools`, through the `OfMCPToolset` variant, with:

```go
&anthropic.BetaManagedAgentsMCPToolsetParams{MCPServerName: "github"}
```

A readable title has its own home: the agent's `Name` field, for example `"GitHub Assistant"`. GitHub credentials appear in neither struct, since they live in a vault attached to the session.